Claude Desktop v20.24353.0 was released on 2027-01-05. The desktop app ships with a copy of Claude Code inside it, and this release bundled Claude Code version 2.1.359. The two version numbers are separate: 20.24353.0 identifies the desktop app, while 2.1.359 identifies the Claude Code build that was packaged with it.